Boards in Canopy, the JIRA-like app whose build plan sits in Anthropic's archived riv2025-long-horizon-coding-agent-demo repository, are named "Board" by default, and a project can have several. A board holds an array of columns. Every column carries a `statusCategory` (todo, in_progress or done) and a `sortOrder`, and may carry a work-in-progress limit (`wipLimit`) and a header `color`. The board itself has an optional `filterQuery`, a JQL-like filter, and a `swimlaneBy` setting of none, assignee, epic or priority.